`/revise-claude-md`, a slash command in the claude-md-management plugin from Anthropic's claude-plugins-official repository, lists three things for Claude to avoid when it drafts additions to CLAUDE.md. The first is verbose explanations, the second is obvious information, and the third is one-off fixes unlikely to recur. The list appears in the command's drafting step, where learnings from a Claude Code session are written up as proposed lines for the project memory file.